**`param.Override` and `SetExtraFields` sound like the same escape hatch to me. When would I pick one over the other in Anthropic's Go library?**

They work at different scopes. `param.Override[T](any)` is a generic function that sends a custom value in place of a whole struct of type `T`. With an illustrative `FooParams` type, this sends the number 12 where an object would normally appear:

```go
custom := param.Override[anthropic.FooParams](12)
```

`SetExtraFields(map[string]any)` is a method on request structs that deals in individual keys: it adds fields to the request body and overwrites any struct field with a matching key. Use it to change or add a key, and only with trusted data, for security reasons. Use `param.Override` when the struct as a whole has to be replaced.